Priya, a QA engineer, is reviewing a colleague's input form that accepts the ID of a Claude artifact version. The form allows digits only, and it rejects the value she pastes in because the value starts with letters and contains underscores.

The form's rule is wrong. The ID feeds the Download artifact content endpoint of the Claude API's Compliance API, whose `artifact_version_id` path parameter is a string holding a tagged ID. The documented example is `claude_artifact_version_abc123`, which begins with a readable tag, `claude_artifact_version_`, followed by further characters.

Priya asks for the field to be treated as a string and passed whole into the URL:

```
GET /v1/compliance/apps/artifacts/claude_artifact_version_abc123/content
```

With a real ID in that position, the endpoint returns the full text content of the artifact version. It is offered for compliance purposes.